A territory planner at a software reseller wants to rank customer companies by size and see where each one is billed. She knows the CRM holds revenue and headcount but not what those columns are called in the API.

In Salesforce the `Account` sObject (the API's term for a record type) carries this data. The API reference of the salesforce-api skill, part of the salesforce plugin in Anthropic's claude-tag-plugins repository, lists its common fields: `Name`, `Industry`, `Type`, `AnnualRevenue`, `NumberOfEmployees`, `BillingCity/State/Country`, `Website`, `Phone`, `OwnerId` and `ParentId`.

SOQL, Salesforce's query language, has no `*`, so she names the fields she needs and passes the query as the `q` parameter of `GET /query`:

```
SELECT Name, Industry, AnnualRevenue, NumberOfEmployees, BillingCity
FROM Account
WHERE Industry='Tech'
ORDER BY AnnualRevenue DESC NULLS LAST
```

`Website` and `Phone` can be added for contact details.